**Setting `startupTimeout` on a Claude Code plugin LSP server**

`startupTimeout`, set on a language server entry in a Claude Code plugin's `.lsp.json` or `lspServers` key, puts a deadline on startup. If the server doesn't start within that time, the waiting request fails and Claude Code stops the server. The next request triggers a restart, up to `maxRestarts` times, which is three by default. Should the last restart also time out, or should `restartOnCrash` be `false`, the server stays stopped until you run `/reload-plugins`.